**Can't locate the Verification Portal**

*People keep telling me the EFS terms are "in the Verification Portal," but nobody says how to open it. I'm the admin, and we use Claude Models on Google Cloud (Anthropic managed). Is there a link?*

You reach it from the Claude Console. Go to the Grants or Programs page at https://platform.claude.com/settings/grants and click **Open Verification Portal**. That button is how an admin begins accepting the terms for Enterprise Frontier Safeguards (EFS). From there, follow the terms-acceptance instructions for Claude Models on Google Cloud (Anthropic managed). An admin on Claude Platform on AWS uses the same page and button, then follows the AWS instructions. For EFS on your own team's work in an internal organization, contact your Anthropic account team instead of using the portal.